A print shop's engineering team, working on AWS, is planning an order-triage agent on Managed Agents. When a press jams, a supervisor must be able to tell the running session to stop promising same-day delivery. The team already uses Amazon Bedrock (bedrock-runtime) and assumes the agent can live there.

The capability they need is mid-conversation system messages, which add operator instructions partway through a conversation. Amazon Bedrock (bedrock-runtime) lists the feature for the Messages API alone, through InvokeModel and not Converse. Claude Platform on AWS lists it as available for both Managed Agents and the Messages API, so the agent belongs there.

On Claude Platform on AWS, the team picks a listed model such as Claude Opus 5.5 and sends a `system.message` event when the press jams. The instruction covers that turn and all later turns. The agent's own `system` field cannot change during a session.